**Q: I keep seeing permission strings like `patient/Observation.rs` in FHIR apps. What's the grammar behind them?**

Those are SMART v2 scopes, the current scope standard in SMART on FHIR (the OAuth 2.0-based authorization framework for FHIR APIs). The `smart-auth.md` reference in the `fhir-developer` skill of Anthropic's Claude for Healthcare plugin gives the pattern as:

```
<context>/<resource>.<permissions>
```

The context is one of `patient`, `user` or `system`. The resource is a resource type such as `Patient` or `Observation`, or the wildcard `*`. The permissions are single letters: `c` for create, `r` for read, `u` for update, `d` for delete and `s` for search. In your example, `patient` is the context, `Observation` is the resource, and `rs` means read and search.